**Handover letter to the new administrator of our Managed Agents server**

Hello Tomas,

You now administer our self-hosted Claude Managed Agents server, which runs on Kubernetes. Risk detection reviews agent sessions there, sends email about new high-risk ones, and can pause agents automatically. Two kinds of request will reach you.

The first is "please resume my agent." When risk detection or an administrator has paused an agent, only an administrator can resume it, so team members have to ask you. Keep in mind that an agent that still meets the automatic pause rule can be paused again by the next check.

If you open the agent's page and find no **Resume**, risk detection might be off on the server. Work through the reasons that it goes missing from the console: a custom authorization service, a server set up for several tenants or to reject calls with no workspace, a release without the feature, `risk_detection.serve` set to `false`, an unapplied migration, missing database privileges, or a proxy that doesn't pass `/cma-server/console/features` with the caller's `Authorization` header.

The second request is "the settings change didn't work." Read the log before you restart anything:

```
kubectl -n cma-server logs -l anthropic.com/role=server --tail=-1 --prefix
```

All settings errors show up there, whether they concern mail, `console.url`, or the settings file itself. The `check-mail` command also prints the mail ones, so it helps with a mail question but not with the others. Once you've corrected the setting that a message points to, restart the server.

Regards,
Ines